**I want to change the storage bucket for just one region in my Google Cloud project's data controls for Claude. A colleague told me the update replaces everything, so I'd have to resend every region or lose their settings. Is that how it works?**

Your colleague is mistaken. The beta Claude API endpoint "Update Google-Managed Project Data Controls" leaves alone whatever you omit: controls and regions that aren't in your request stay as they are. You can send only the region whose bucket you want to change.

```
POST /v1/organizations/providers/google/projects/{project_number}/data_controls
```

Through this same POST you can turn a control on or off, or change the key or the bucket that is set for a region. Here `{project_number}` is the number of your Google Cloud project.